`agent.custom_tool_use` is the Claude Managed Agents event for a call to a custom tool, and it can carry `evaluated_permission === 'ask'` like other tool-use events. Answering it with a `user.tool_confirmation` whose `result` is `'allow'` settles the permission question only. Nothing executes as a consequence of that confirmation: the custom tool's call remains the client's to run.